`--health-host 127.0.0.1` restricts the Claude Code self-hosted orchestrator's `/healthz` and `/metrics` endpoints to the loopback address. Without the flag, the orchestrator, which starts runners on demand, serves both on every network interface. With it, clients that connect over the network fail. `127.0.0.1` is the only accepted value, and anything else makes the orchestrator exit at startup. The flag requires Claude Code v2.1.334 or later. Self-hosted environments are in public beta on Team and Enterprise plans.

```bash
claude self-hosted-runner orchestrator --hooks-dir ./hooks --health-host 127.0.0.1
```